When a safety classifier declines a Claude API request, the second try on another model can happen inside the API instead of in application code. The mechanism is server-side fallback, in beta on the Claude API and on Claude Models on Google Cloud (Anthropic managed), and a request gets it by including `fallbacks`. Supported models include `claude-opus-5-6`, `claude-sonnet-5-6` and `claude-fable-5-2`. The field covers that one request and does not extend to model calls made by the developer's tools. Batch processing does not accept it.